Discovering a Model Context Protocol (MCP) server can happen in two overlapping ways under the stateless design, and the overlap is intentional. HTTP-oriented discovery is served by the MCP Server Card, the `.well-known/mcp.json` document proposed in SEP-2127. Discovery that behaves the same over STDIO and HTTP is served by one unified RPC, `server/discover`. Where it applies, the two mechanisms should carry aligned content. SEP-2575, created 2025-06-18 and Final, made the decision to keep both; it reflects the design as accepted, and the current specification gives up-to-date requirements.